The path `/v1/compliance/organizations/{org_uuid}/settings`, called with GET, is the Get effective organization settings endpoint of Anthropic's Compliance API. Each call covers exactly one organization, the one whose UUID fills `{org_uuid}`, and answers with the settings currently in force there. That organization has to be a linked organization, meaning one that sits under your parent organization. The parent itself is not accepted as a target, so a job that walks the whole tree makes one request per linked organization and skips the parent.